**What are you building, and why do you need higher limits?** is the descriptive field of the **Request higher limits** form in the Claude Console for Claude Platform on AWS. It carries three kinds of information: your use case and the reason for the request, token numbers for any model whose needs differ from the peak figures entered above it, and any need for a higher usage tier or spend cap. The form offers no dedicated field for the tier or cap. The next field, **Expected monthly spend**, accepts a whole number of US dollars.